A construction company's developer is finishing a Windows site-meeting app. Her checklist covers headsets and webcams changing, blueprints sent between attendees, a foreman invited by phone, and a worker with several cameras. She wants the event names for each item.

They are callbacks of `IZoomVideoSDKDelegate`, the Zoom Video SDK's event class, listed in the Windows reference of the Zoom plugin for Claude (anthropics/knowledge-work-plugins). Device events are `onMicSpeakerVolumeChanged`, `onAudioDeviceStatusChanged`, `onTestMicStatusChanged`, `onSelectedAudioDeviceChanged` and `onCameraListChanged`. File transfer uses `onSendFileStatus` and `onReceiveFileStatus`. Phone events use `onInviteByPhoneStatus` and `onCalloutJoinSuccess`, the latter when a callout user joins. CRC device status arrives through `onCallCRCDeviceStatusChanged`. Multi-camera streams use a callback that passes a raw data pipe:

```cpp
void onMultiCameraStreamStatusChanged(ZoomVideoSDKMultiCameraStreamStatus status,
                                      IZoomVideoSDKUser* user,
                                      IZoomVideoSDKRawDataPipe* pipe) override {}
```

Any she does not use still needs an implementation, which may be empty.